Two services at a crop-advisory company call `claude-fable-5-2` from Python, and both should hand declined questions to a second model. One names its backup in a list, while the other is about to pass the single word `"default"`. The engineer wants one shared beta string for both.

Server-side refusal fallbacks on the Claude API are a beta, and the accepted value depends on the form of `fallbacks`. The array form takes `server-side-fallback-2026-06-01` or `server-side-fallback-2026-07-01`. The scalar form, `fallbacks: "default"`, needs `server-side-fallback-2026-07-01`. Every other `server-side-fallback-*` value returns a 400 error. The July string is therefore the one to share.

```python
response = client.beta.messages.create(
    model="claude-fable-5-2",
    max_tokens=16000,
    betas=["server-side-fallback-2026-07-01"],
    fallbacks=[{"model": "claude-opus-4-8"}],
    messages=[{"role": "user", "content": "..."}],
)
```

Neither form is an option in the Batches API or on Amazon Bedrock, Vertex AI or Microsoft Foundry, and Claude Platform on AWS is not listed as supporting the parameter.